# Annotated listing: server and toolset constants in Python

A small module holds the MCP settings for an agenda app that calls `claude-opus-5-6` with the Anthropic Python SDK. The app uses the MCP connector, the beta Messages API feature for remote Model Context Protocol servers. `SERVER` goes into the `mcp_servers` argument of `client.beta.messages.create`, and `TOOLSET` goes into `tools`, alongside one MCP beta name in `betas` that the platform accepts.

```python
SERVER = {
    "type": "url",
    "url": "https://example-server.modelcontextprotocol.io/sse",
    "name": "google-calendar-mcp",  # (1)
}

TOOLSET = {
    "type": "mcp_toolset",
    "mcp_server_name": "google-calendar-mcp",
    "default_config": {"enabled": False, "defer_loading": True},  # (2) (3)
    "configs": {
        "search_events": {"enabled": True, "defer_loading": False},  # (4)
        "list_events": {"enabled": True},  # (5)
    },
}
```

1. The name is short and uses only letters and hyphens. ASCII letters, digits, hyphens and underscores are the safe characters. With Claude Opus 5.6 or Claude Sonnet 5.6, an empty name, an overly long one, or one like `localhost:8080` with its colon gets a 400 carrying `mcp_server_name_invalid`.
2. Disabling by default makes this an allowlist. Only tools switched on by name in `configs` are available, and adding `"create_event": {"enabled": True}` would admit a third.
3. A `defer_loading` value of true means a tool's description is not sent to the model at first, whereas the system default is false. The setting is used with the tool search tool, which searches large tool sets and is not configured in this listing.
4. This entry overrides both defaults, so `search_events` is on and is not deferred.
5. Nothing here sets `defer_loading`, so `list_events` is on and inherits deferral. Every tool absent from `configs` is disabled.